**Setup faults that silence the preserved-thinking check**

A proxy or gateway that discards the `anthropic-beta` header or the `block_binding` field can keep the Claude API from reporting broken thinking blocks. So can a request that never had the beta header, a typo in the field name, an incorrect model id, or a platform that does not offer the binding controls. In each case, editing the first user message and replaying a thinking block can pass without a drop, although a preserved-thinking model such as Claude Opus 5.5 should report one in this test. The `drop_block_probe.py` self-test labels this outcome `NOT WIRED`.